High volume, tedium and low creative reward marked content review as the job one Miro manager dreaded most, and it became her starting point for automation. From that experience she drew a rule for newcomers: pick the dreaded task first and pass over the impressive-sounding one. The manager is Nicole Judson, Miro's Influencer Marketing Manager, answering Anthropic's question about the right starting point for a team new to Claude Cowork.